**Which Claude connector provides `search-flight` and `feedback-to-devs`**

Two tool names, `search-flight` and `feedback-to-devs`, appear together on one listing in the Claude marketplace. The pair makes up the whole tool list of a connector whose stated purpose is bringing flight search directly into Claude. Both tools belong to the Kiwi.com connector, which works with Claude and Claude Desktop.